**If I only want the final message from Claude, why would I stream? And what goes into the request for a long agentic search run?**

Streaming makes the read timeout apply per event instead of per response, which matters when server-side tools run for many minutes. The Claude Cookbook's agentic search loop streams through the Python SDK's beta namespace and collects the finished message:

```python
request = {
    "model": "claude-sonnet-5-5",
    "max_tokens": 64_000,
    "tools": TOOLS,
    "betas": ["compact-2026-01-12", "task-budgets-2026-03-13"],
    "thinking": {"type": "adaptive"},
    "output_config": OUTPUT_CONFIG,
    "context_management": CONTEXT_MANAGEMENT,
    "messages": messages,
}
with client.beta.messages.stream(**request) as stream:
    response = stream.get_final_message()
```

`TOOLS` lists code execution, web search and web fetch. `OUTPUT_CONFIG` holds effort and the task budget, and `CONTEXT_MANAGEMENT` holds the compaction settings. The client's read timeout is set to 3,600 seconds, and the harness requires `anthropic` 0.111.0 or later.